Ms. Okonkwo's eighth-grade standard bundles several separate skills under one heading. She wants a two-question exit check and cannot see how two questions could cover all of it.

The k12-check-for-understanding skill, published in anthropics/k12-teacher-skills, narrows the target in this case. It builds checks of only 1–3 items. With the Learning Commons Knowledge Graph connector available, it has Claude look up the standard with `find_standard_statement`. When the result includes `subStandards`, the standard's sub-parts, the skill says the sub-part is usually the right anchor for the check. The reason it gives is that a parent standard spanning several sub-parts is too broad for 1–3 items. The word "usually" makes this a default, but for Ms. Okonkwo it points toward one sub-part instead of the whole heading.